Putting a reconnected Claude Tag authorization server into some other existing bundle can widen access in two directions. The server becomes usable wherever that bundle already applies, and each place added for the server's sake receives the bundle's other contents too. To keep the reach as it was when the original bundle can't be selected, note the connection's places from the connector's **Access from** table before removal. Then create a new bundle holding only this server, and apply it to just those places.